**`/mcp` and `/context all` in Claude Code**

Two Claude Code commands report on MCP servers, which connect Claude to external services and tools:

```
/mcp
/context all
```

`/mcp` shows each server's connection status. `/context all` shows how many tokens each loaded MCP tool uses. If a remote server drops, Claude Code reconnects to it automatically, and you can disconnect servers that you are not actively using.